As its title says, the Anthropic example "Streaming thinking summaries" streams a summary. The text that an application displays from a thinking block on Claude Platform is not Claude's raw thinking, meaning the full reasoning Claude does before it answers. A different model writes the summary from that full thinking and keeps the key ideas. Changing the `display` value does not help, because none of its values returns the raw thinking. In the rare case that a developer needs it, the route is to contact Anthropic sales at sales@anthropic.com.